**What typically follows single-cell quality control**

Once a single-cell RNA-seq dataset has passed through quality control, downstream analysis typically includes correcting for ambient RNA, detecting doublets and normalizing the data. Feature selection with dimensionality reduction is also typical, as is clustering the cells and annotating their cell types. This list of downstream steps is the one given by single-cell-rna-qc, a skill that Anthropic publishes in the bio-research plugin of its knowledge-work-plugins repository on GitHub.